**No days-of-cover figure when nothing sells**

A product with no sales in the past 28 days is not being depleted, so any estimate of how many days its stock will last would be a mistake or meaningless. Claude is directed not to calculate one. Such products normally join the slow movers marked for clearing out, with a single carve-out: when the owner has named a season that the product sits inside, it is placed on a watch list with a date. Both rules appear in inventory-planner, a skill from Anthropic's Small Business plugin.